**Q: Where did Routines go? A colleague's Claude Code Desktop sidebar says "Scheduled", mine says "Routines", and I can't tell if we have the same feature.**

You have the same feature under two names. Cloud scheduled tasks were formerly called routines, and an app that still uses the earlier name labels things differently:

- **Routines** appears where your colleague sees **Scheduled**.
- **New routine** appears where your colleague sees **New task**.

When you follow instructions written with the current names, click the older label instead. The **Scheduled tasks** page in the Claude Code Desktop app isn't limited to cloud work: it lists both local scheduled tasks, which run on your machine, and cloud scheduled tasks.